**How bills reach the ap-processor skill**

The ap-processor skill is part of Anthropic's Small Business plugin, published in the GitHub repository anthropics/knowledge-work-plugins. Its intake and extraction reference names six places that accounts-payable (AP) documents come from and ranks them by how clean the data arrives:

1. A mail AP label or folder (Gmail or Microsoft 365), or a `bills@` alias
2. Vendor portal notification emails
3. Uploaded PDFs
4. Phone photos of paper
5. Ramp or Expensify feeds
6. Vendor statements

Mail comes first in the ranking. It delivers a PDF attachment together with context about the sender. The thing to watch for is a vendor who writes the invoice into the message body and attaches nothing. A portal notification also arrives by email, but it carries a link and no document. That email is not a bill by itself, so the skill has Claude ask the owner to download the invoice or forward the PDF.

An uploaded PDF gives clean text extraction, with one exception: a scanned PDF is an image and is handled as a photo. Phone photos yield "whatever the light allowed." Glare, cropping and skew are common in them, and the reference says that low-confidence fields are the norm for photos rather than the exception.

The reference also describes a one-time inbox setup. If the owner has no AP label, Claude is told to offer to create one and to give the owner a forwarding address to use with vendors. According to the skill, that single change removes most of the manual work permanently.